VHS (github.com/charmbracelet/vhs) is the tool used to record the demo GIF at the top of the anthropics/anthropic-cli README, a demo of the `ant` Claude Platform CLI. The recording is made from the file `.github/demo.tape`. After a contributor changes the tape or the examples it shows, the GIF is re-recorded with:

```sh
$ ./scripts/record-demo
```